The step-down loop in Python fallback credit recovery (Claude API beta, `fallback-credit-2026-07-01`) walks through `attempts`, a list of message and token pairs for retrying a refused request on another model. It stops at the first success. A 400 error on an earlier attempt moves on silently, and a 400 error on the final attempt is raised to the caller. `send` is the application's request helper.

```python
for index, (retry_messages, retry_token) in enumerate(attempts, start=1):
    try:
        response = send("claude-opus-4-8", retry_messages, retry_token)
        break
    except anthropic.BadRequestError:
        if index == len(attempts):
            raise
```